**Upgrading the worker model but not its consultant**

Marco's database-migration agent has one Claude model carrying out the schema changes and another that it consults along the way. He set this up with the advisor tool, where the working model is called the executor and the consulted one the advisor. He has just changed the executor from `claude-fable-5-1` to `claude-fable-5-2` and left the advisor's setting as it was.

That leftover setting is one of the breaking changes from Claude Fable 5.1. A Claude Fable 5.2 executor needs a Claude Fable 5.2 or Claude Mythos 5.2 advisor, so the advisor's `model` must be `claude-fable-5-2` or `claude-mythos-5-2`. Claude Mythos 5.2 is available only to organizations verified through Anthropic's verification programs, such as the Cyber Verification Program. Marco's company isn't verified, so he sets the advisor's `model` to `claude-fable-5-2`.